**`tools` on a session request triggers web tool validation**

`tools` (`Tools` in C# and Go), when supplied on a session create or session update, makes Claude Managed Agents (beta header `managed-agents-2026-04-01`) validate the `web_search` and `web_fetch` settings. Agent create and agent update validate them too. The check on these requests goes beyond format and limits: the API also rejects any domain in `allowed_domains` that Anthropic's crawler is not allowed to access, even when the hostname is written correctly.